**Q: Do I need separate requests to get an Excel dashboard and a slide deck out of Claude?**

No. With code execution and file creation enabled in settings, the Claude app can produce both from one program data file and one prompt: an .xlsx dashboard, a .pptx presentation and a summary of key findings. In Claude Academy's program data example, the workbook has five parts:

- an Executive Dashboard with annual key metrics and top performers
- a Program Data sheet with all source data, frozen headers and filters
- Satisfaction Analysis, with trends by program and quarter
- Learning Outcomes, with pre/post test comparisons and effectiveness scores
- Quarterly Comparison, with growth indicators and trend analysis

The example's findings summary reported a 94% completion rate and a 4.7/5.0 satisfaction score across 2,600+ participants.